**Reading and changing which plugins a Bundle loads**

Seeing which plugins a Claude Tag Bundle holds, and changing that set from your own systems, takes two operations: a get and an update. A Bundle provides Claude's tools in Slack, and each update overwrites its full plugin list, so send the list from a fresh read. In the Python SDK, the update looks like this:

```python
client = anthropic.Anthropic()

result = client.beta.organization.claude_tag.bundles.plugins.update(
    "capp_011CZkZjLP1cWxj5EtMmdgbq",
    plugin_ids=["plugin_01Hq3vX8kZcN2mB7pR4tY9wL", "plugin_01Mr2wP7sU3aJ8vX5cY6nS9t"],
)
```

Both operations are in beta, for Claude Enterprise organizations only. They're the Claude Tag API's Bundle plugins endpoints, found in the API reference at `organization/claude_tag/bundles/plugins`.